# Onboarding briefing for Claude Cowork members on Team and Enterprise plans

**The home screen may reflect your company.** Claude Cowork surfaces your organization's branding, including a redesigned home screen tailored to your team. Branding is configured by Team and Enterprise owners in **Organization settings**, so requests to change it go to an owner.

**Where your work is saved depends on where the session runs.** For a session in the cloud, which runs on Anthropic's infrastructure, the session and its files are saved to your Claude account. For a local session, which runs on your own machine, Cowork stores the conversation history on your computer.

**Prompt injection remains possible.** In a prompt injection attack, content that Claude encounters carries planted instructions meant to redirect it. Because Cowork is agentic (it acts for you) and can access the internet, it has risks of its own. Anthropic has put safety measures in place, model training and content classifiers among them, but the chance of an attack is non-zero.

**Four habits reduce your exposure.** Suppose you ask Cowork to gather competitor pricing from the web and summarize it in a file:

1. Before starting, check what you're sharing, and avoid granting access to files that hold sensitive information.
2. Point Claude to sources you trust, and limit its browser and web access to those.
3. While the task runs, monitor Claude for suspicious actions, such as steps unrelated to the pricing summary.
4. If you notice suspicious behavior, report it immediately.